**Bringing earlier desktop science work into Claude**

A researcher who did work in the standalone Claude Science desktop app can add it to Claude at https://claude.ai/move-claude-science. That address matters because the desktop app has shut down. The product continues inside Claude itself: instead of launching a separate application, people now turn on Claude Science in Claude.